**Claude Code says "Configuration error" on launch. Which file is that about, and have I lost what was in it?**

The file is `~/.claude.json`, where Claude Code saves the global config options, and the Configuration error means it can't be parsed. It is a different file from `~/.claude/settings.json`; invalid JSON in that one is reported as a Settings Error.

The broken contents are preserved. Claude Code copies the unparseable file into a backups folder under a name that ends in a timestamp:

```text
~/.claude/backups/.claude.json.corrupted.<timestamp>
```

In an interactive session, Claude Code then asks whether to exit and fix the file, reset to the default configuration, or restore a backup if it finds a usable one.